One number in the budget summary looks too high to the nonprofit treasurer who must present it tomorrow. Claude Fable 5 produced the summary in Claude Cowork, and he wants to know how it got there. Anthropic advises reviewing finished work the way he would a colleague's, by opening the files Claude produced and reading them, which is how he spotted the figure.

When something appears off, the record of the run is still in the conversation. He can scroll back through the steps Claude listed as it worked, including the files it read and the tools it used. He can expand Claude's thinking to see the reasoning behind a decision. Or he can ask directly, "Where did this figure come from?" and, according to Anthropic's July 2026 article, Claude will point him to the source of that number.